**Q: We run Claude Platform on AWS. Do I archive a workspace by calling api.anthropic.com with an API key?**

On Claude Platform on AWS, the beta Archive Workspace request goes to a regional AWS host and is signed with SigV4 (AWS request signing) using your AWS credentials:

```bash
curl https://aws-external-anthropic.$AWS_REGION.api.aws/v1/organizations/workspaces/$WORKSPACE_ID/archive \
    -X POST \
    -H 'anthropic-version: 2026-10-21' \
    --aws-sigv4 "aws:amz:$AWS_REGION:aws-external-anthropic" \
    --user "$AWS_ACCESS_KEY_ID:$AWS_SECRET_ACCESS_KEY" \
    -H "x-amz-security-token: $AWS_SESSION_TOKEN" \
    -H "anthropic-workspace-id: $ANTHROPIC_AWS_WORKSPACE_ID"
```

`$WORKSPACE_ID` in the path names the workspace to archive. `$ANTHROPIC_AWS_WORKSPACE_ID` is a separate variable that fills the `anthropic-workspace-id` header. The region appears twice, once in the hostname and once in the `--aws-sigv4` value.